A bootcamp graduate clones Anthropic's claude-cookbooks repository on GitHub to learn how an agent could screen suspicious payments against a database. She finds a folder of small Python files near the notebooks and wonders whether she has to study them before anything else.

That folder is `managed_agents/mongodb_on_cma`, and she can leave it for later. It is setup boilerplate for the "Fraud Review Agent with MongoDB Atlas and Claude Managed Agents" cookbook. Claude Managed Agents is Anthropic's hosted runtime for stateful, tool-using agents. The package holds only the pieces that the notebook imports rather than reads: `config.py`, `embeddings.py`, `tools.py`, `ap2_mandates.py` and `seed.py`. It also contains a `self_hosted_sandbox/` directory, which is a Docker image and is not imported by anything. Her place to start is the notebook, because the teaching code lives there inline.